Priya maintains a test-automation agent that starts long test runs in the background. Her logging code counts the calls in which Claude fetches a background job's results, and since her last upgrade that counter has stayed at zero.

Her agent is built on the Python Agent SDK, and the counter was matching a built-in tool called `TaskOutput`. That tool retrieved output from a background task, whether the task was still running or had completed, and `BashOutput` was accepted as an alias for it. Claude Code v2.1.277 removed it.

From that version on, Claude gets a background task's results by opening the task's output file with the `Read` tool. Priya should drop her checks for `TaskOutput` and `BashOutput` and look for `Read` calls on the output file instead.